The IP manager at a software company juggles three recurring chores: reading contractor agreements to see who owns the work, checking the licenses of outside code that developers pull in, and making sure no registration lapses.

The ip-legal plugin from Anthropic's Claude for Legal repository maps to all three. `/ip-legal:ip-clause-review` reviews intellectual property clauses, namely assignment, license and warranties. `/ip-legal:oss-review` runs an open source license compliance check. `/ip-legal:portfolio` tracks IP portfolio deadlines and renewals.

For deadlines there is also an agent that runs on a schedule instead of through a slash command. The ip-renewal-watcher agent produces a weekly report of IP portfolio deadlines, so upcoming dates reach him without a manual request. All of this output is a draft for attorney review; the plugins make a lawyer's review faster and do not replace it.